The eval report for a Claude-powered application does not depend on how the app was run, only on the shape of the files it is given. Any harness can therefore feed the report once its output is converted into `results.jsonl` and `traces/` following the report's schema. A team's current runner stays in place, and its scoring function gets a wrapper instead of a rewrite. The small conversion layer that makes this work in `/claude-api build-eval` is a thin adapter on the existing harness.